Amazon Bedrock, Microsoft Foundry, and Claude Models on Google Cloud (Google managed) share one rule for end-customer zero data retention (ZDR): the Anthropic account team confirms that access is on. The Claude API, Claude Platform on AWS, and Claude Models on Google Cloud (Anthropic managed) work differently. There, the company confirms its retention settings and sends a test request. Either way, the check comes before traffic from eligible customers is moved.